**Q: My loop over beta files in Go checks `HasMore` and passes `LastID` as `AfterID`. It stopped compiling after an SDK upgrade. What should it use?**

Version 1.68.0 of the Anthropic Go SDK (2026-08-27) changed how `client.Beta.Files.List()` paginates:

```
Before: pagination.Page[BetaFileMetadata]        Data, HasMore, FirstID, LastID
After:  pagination.PageCursor[BetaFileMetadata]  Data, NextPage
```

On the request side, `BetaFileListParams` moved to `Page` and `IDs`, replacing `BeforeID` and `AfterID`. The files are still in `Data`, but `HasMore`, `FirstID` and `LastID` gave way to `NextPage`.

The auto-paging helper changed in the same release. `ListAutoPaging()` on the beta Files service began returning `pagination.PageCursorAutoPager[BetaFileMetadata]`, so update any variable or function signature that names its earlier type.